**My long-running Claude agent has no sense of how much room it has left. Is there an API feature that gives it a token allowance to plan around?**

Yes: task budgets, a beta feature of the Claude API (beta header `task-budgets-2026-03-13`). You state how many tokens Claude has for one full agentic loop, meaning everything it does in response to one user message that carries no tool results. Thinking, tool calls, tool results and output all draw from that allowance.

A supported model such as `claude-opus-5-6` receives a running countdown while it works. It uses the countdown to prioritize the remaining work and to finish gracefully as the tokens are consumed. The budget is advisory: it is a signal that the model regulates itself against.